**Porting a multiagent definition from Python**

Moving a Claude Managed Agents (beta) agent definition out of Python means renaming fields. In Go or C#, the block that configures work handed to other agents is `Multiagent`, its delegation and workflow settings are `Subagents` and `Workflows`, and each list of existing agents is `PredefinedAgents`. Java and PHP write that list as `predefinedAgents`. All of these correspond to `multiagent`, `subagents`, `workflows` and `predefined_agents` in the `multiagent_20261001` type, which Amazon Bedrock does not take.